Priyanka maintains a few Ruby scripts for a landscaping firm and wants Claude for Desktop to be able to look up weather alerts through code she writes herself. Her laptop has had the same Ruby install for a long time, and she isn't sure it is new enough.

What she needs to build is a Model Context Protocol (MCP) server, a program that exposes tools to a host application such as Claude for Desktop. The Ruby track of the "Build an MCP server" weather tutorial (MCP docs version 2026-07-28) has two system requirements: Ruby 3.4 or higher, and version 1.6.0 or higher of the Ruby MCP SDK. She can see which Ruby she has by running:

```bash
ruby --version
```

If the reported version is below 3.4, she has to upgrade Ruby before she starts building.